**`stop_details` in the beta types of the Anthropic SDK for Rust**

`stop_details` changed shape in version 0.5.0 of the Anthropic SDK for Rust, released on 2026-12-22. In the beta types it became a union, meaning a value that can be one of several types, so code has to check which type it holds before reading a refusal's fields. That release also added `schema_enforcement_failed` to the beta `stop_details` types.